Seven small output choices give a distributed Claude Code slash command a polished feel. Emoji and symbols are used consistently, columns line up, numbers carry thousands separators, and color and formatting are applied appropriately. The command also shows progress indicators and an estimate of the time remaining, and it confirms when an operation has succeeded. That list of details is the professional-polish guidance in `marketplace-considerations.md`, which belongs to the command-development skill of the plugin-dev plugin in Anthropic's claude-plugins-official repository.